# The On-Call Kit's Loop Compared with Its INC-2033 Test Fixture

Anthropic's On-Call Kit, published at `anthropics/oncall-kit` on GitHub as an unmaintained reference implementation, describes a loop for handling incidents. An alert fires, Claude investigates and posts a first-pass diagnosis with a link behind every claim, and a human decides what to do. Claude then watches the fix land and writes down what was learned.

The repository also ships sample incident threads as test fixtures. The file `test-fixtures/corpus/threads/INC-2033.md` is explicitly marked fictional and dated 2026-07-01. It takes the form of a chat conversation that moves from an alert to a first guess, then through investigation, root cause and fix, and ends in resolution. Setting it beside the kit's loop shows where the two differ.

| Stage | The kit's loop | INC-2033 thread |
|---|---|---|
| Start | An alert fires | alerts-bot reports `mq-depth` firing at 15:45 |
| Investigation | Claude investigates and posts a linked diagnosis | Dan Kovac rejects a slow-upstream-CI guess, then checks the `mq.depth` panel, coordinator logs and releases feed |
| Decision | A human decides | Dan Kovac names a retry storm as root cause and pauses retries |
| Close | Claude watches the fix and records lessons | Dan Kovac resolves at +31m with metrics back to baseline |

Claude never speaks in INC-2033. Apart from the bot's opening alert, every message comes from one fictional person, and his wrong first guess stays in the record. The kit's guided setup reads a team's past incidents, including alert threads, and drafts playbooks from them, so teams do not write those playbooks from scratch.